Months ago, Viktor hard-coded a dated beta string into the helper that fetches user records for his Ruby app. Since upgrading the SDK, the responses no longer line up with the fields that the SDK's types describe.

The cause lies in Anthropic Ruby SDK 2.18.0, released on 2026-12-07. The beta user profiles resource took on the same fields as the generally available resource, plus `policy_attestations`, and stopped sending a beta value by default. Passing either of these older values still returned that older format:

- `user-profiles-2026-08-18`
- `user-profiles-2026-09-04`

The types in 2.18.0 do not describe that older format, which is the mismatch Viktor sees. He should remove the old beta value from his helper so that responses match the types. If he needs `policy_attestations`, the value to pass is `platform-efs-attestation-2026-11-05`.